A marathon sign-up assistant in Java, running Claude Opus 5.6, received `navigate`, `left_click`, `type` and `screenshot` in a single turn. The click failed. The developer's code stopped correctly but answered the last two calls with a friendly note of its own, "skipped, sorry".

Browser use on the Claude API (`browser_toolset_20260801`, where Claude drives a browser that the application runs) prescribes the reply for a hand-written executor. The failed call gets `is_error: true` with a description, no later action in the turn is run, and each later call gets `is_error: true` with fixed wording. The four `tool_result` blocks are:

- `navigate`: its normal result.
- `left_click`: `is_error: true` and a description of the failure.
- `type` and `screenshot`: `is_error: true` and the exact text `Not executed: an earlier action in this turn failed.`

Each result echoes `"toolset_name": "browser"`, and leaving a call unanswered gets the next request rejected.